`cma-server-admin login` signs a developer in to a self-hosted Claude Managed Agents server through the organization's identity provider. The developer runs it from the top of the extracted archive and passes the server's URL:

```bash
./cma-server-admin login https://cma.example.com
```

The command first opens the provider's sign-in page in a browser. It then writes a profile for the `ant` CLI under the name `cma-server`.